`git lfs pull`, run in the checkout of a Claude Code plugin or marketplace, fetches its Git LFS files. The step matters because of a change in Claude Code 2.1.274 (September 17, 2026): plugin and marketplace clones stopped downloading Git LFS files and began leaving them as pointers.

```
git lfs pull
```